Whenever a call to Claude fails, a Ruby bike-rental site should show its stock route description in place of the generated one. The developer has wrapped the call in a catch-all handler, which also swallows typos and bugs in his own code.

The Anthropic Ruby SDK offers a narrower target. It raises a subclass of `Anthropic::Errors::APIError` in two situations: when it can't connect to the Claude API, and when the API returns an error response, meaning a 4xx or 5xx status. Rescuing that parent class covers both with one clause and leaves unrelated exceptions alone:

```ruby
anthropic = Anthropic::Client.new

begin
  message = anthropic.messages.create(
    max_tokens: 1024,
    messages: [{role: "user", content: "Describe a riverside cycling loop."}],
    model: Anthropic::Model::CLAUDE_OPUS_5_6
  )
rescue Anthropic::Errors::APIError
  puts "A flat, scenic ride along the river."
end
```